A field inspector moves among an office desktop, a laptop and two shared workstations at regional depots. She had learned to budget her logins across all of her Claude apps, because a fourth one anywhere would knock out the session she had opened first.

That habit came from an older rule in Claude for Government. A member used to be limited to 3 active app sign-ins, shared across the Claude apps. Release 2026.09.04.1 changed the limit to 6 in each app, so her four machines fit within a single app's allowance, and sign-ins to one app stopped using up the allowance of another.

The same release changed which sign-in gets dropped. A new sign-in over the limit began signing out the one closest to expiring instead of the oldest one. If she signs in to the same app a seventh time, she loses the sign-in with the least time left.